How many participants will the study need? A graduate student drafting her first trial plan keeps returning to that question, and she wants to know whether the drafting tool she uses has actual code for the calculation.

The clinical-trial-protocol-skill in Anthropic's anthropics/healthcare repository includes a utility script for it, `scripts/sample_size_calculator.py`. The script performs statistical power analysis, and the skill describes it as validated. The skill's Python dependencies, meant for accurate sample size calculations, are scipy >= 1.11.0 and numpy >= 1.24.0, installed with:

```bash
pip install -r requirements.txt
```

"Validated" is the skill's own description of the script. The README still states that generated protocols do not substitute for professional biostatistician review, so the student should bring the resulting number to a biostatistician.